A seed-catalog company's admin screen has a dropdown where staff choose which Claude model updates prices in a desktop inventory program. The backend runs on Claude Platform on AWS, and the developer needs to fill the dropdown with valid choices only.

Driving that program takes the computer use tool, which lets Claude take screenshots and control the mouse and keyboard through the Messages API. Claude Platform on AWS lists it as available, not beta, for 11 models: Claude Fable 5.2, 5.1 and 5; Claude Opus 5.6, 5.5, 5 and 4.8; Claude Sonnet 5.6, 5.5 and 5; and Claude Haiku 5.5.

No Claude Mythos model belongs in the dropdown, since Claude Platform on AWS lists none for computer use. A list copied from the Claude API would wrongly include Claude Mythos 5.2, 5.1 and 5, so the developer should remove those three entries.